`supportedCommands()` and the `slash_commands` list in the init message were reordered in version 0.3.346 of the Claude Agent SDK for TypeScript. Among Claude Code's own commands, the most used ones now come first, and `/compact` is an example of such a command. The change applied to both lists and was described for Claude Code's own commands.